An expansion gave a coffee roaster's wholesale ordering assistant a second server, and that newer machine is the one the developer happens to be logged in to when a fix calls for initializing the connection again. Running the command there looks like a harmless shortcut.

It can do damage. The connection is a Claude Enterprise MCP tunnel on Docker Compose, and its setup component belongs on the first host only. The newer machine is an added host. Running setup there can add a second certificate authority (CA) to the tunnel and replace that host's certificate.

The developer should log in to the first host, change to the install's deployment directory and run setup from there. With the company's own CA, setup needs no token, and the command is `docker compose run --rm -T setup`. The `data/` directory stays in place, because it can hold a CA already on the tunnel.